Vaults in Claude Managed Agents store more than MCP logins. They also accept `environment_variable` credentials, intended for services reached without MCP: command-line tools, SDKs and direct API calls. The real secret is substituted at egress, meaning as the request leaves the sandbox where the agent's tools run. Inside the sandbox only a placeholder is visible. The exception is a service that sends the secret back, in which case the sandbox does see it.